Three events matter to a tool that tracks Anthropic's Safety Cases: a case opens, a case closes, or a case receives a Safety Notice, which is a message from Anthropic. A query by `created_at` falls short here. It overlooks later closings and notices on cases already read, and new cases can slip past it too. One filter in the Safety Cases API (in beta, under the Compliance API) covers all three events since a given time, and that filter is `updated_at[gte]`.